**`Command line arguments` on the `Setting sources` line**

`Command line arguments` is the label that Claude Code's `/status` output gives to settings passed with the `--settings` flag. It appears on the `Setting sources` line of the **Status** tab for a session started like this:

```bash
claude --settings '{"model": "claude-opus-5-5"}'
```

The same line carries an entry for managed settings, the settings an organization deploys, when they are in effect. That entry adds a note in parentheses saying how the managed settings reached your machine.